**What happens without `version.json`**

`version.json` normally holds the `version` string, such as `{"version": "1.2.3"}`, that triggers updates for a plugin in `org-plugins/`, the system-wide directory that Claude Desktop on 3P loads organization plugins from. When a plugin's folder has no such file, Claude Desktop has a fallback: it uses the modification time of the plugin's folder in place of the version string.